**The model refused partway through a task, yet my session still shows `running`. I thought a refusal would end the activity.**

With async tools turned on, it may not. In Claude Managed Agents (beta), async tools let the agent keep working during tool calls, and it makes those calls from short scripts that it writes. A model refusal can stop the agent while those scripts remain open, and an error can do the same. The open scripts can then keep the session in `running` even though the agent itself has stopped. Your client needs to handle this case, and it shouldn't read a `running` status as proof that the agent is still making progress. Also read `stop_details` on idle events and watch `session.error` events.